**Q: Python SDK: which method takes `mcp_servers`, and what else has to be in the call?**

Call `client.beta.messages.create`, since the MCP connector (Claude's link to remote Model Context Protocol servers) is in beta. Pass `mcp_servers`, `tools` and `betas` beside the usual `model`, `max_tokens` and `messages`. Anthropic's basic example uses the `mcp-client-2025-11-20` beta value:

```python
client = anthropic.Anthropic()

response = client.beta.messages.create(
    model="claude-opus-5-6",
    max_tokens=1000,
    messages=[{"role": "user", "content": "What tools do you have available?"}],
    mcp_servers=[
        {
            "type": "url",
            "url": "https://example-server.modelcontextprotocol.io/sse",
            "name": "example-mcp",
            "authorization_token": "YOUR_TOKEN",
        }
    ],
    tools=[{"type": "mcp_toolset", "mcp_server_name": "example-mcp"}],
    betas=["mcp-client-2025-11-20"],
)

print(response)
```

The toolset here has only `type` and `mcp_server_name`, which enables every tool on the server with default configuration.